**Q: One of our machines ran a lot of overtime nobody scheduled. I assume the Claude for Manufacturing production report caps its availability at 100%, since anything higher is impossible?**

No, the daily-production-report skill tells Claude to report the value and not clamp it. Availability is run time divided by planned production time. A machine that ran hours it was never scheduled for can have run time exceeding planned production time, which pushes availability above 100%.

The skill's OEE reference treats a figure such as 118% as a finding about the schedule definition. Silently capping it at 100% would hide two things at once: the overtime itself and the problem with how planned production time was defined.